**Connecting Claude to Claude Docs**

A workspace that wants Claude connected to Claude Docs can get that connection from a plugin Anthropic publishes on GitHub. The repository is anthropics/claude-tag-plugins, a collection of @claude plugins with one plugin per service, covering tools such as Asana, Confluence and Google Drive. The one that provides the Claude Docs connection is named claude-docs, and a getting-started article for Claude Docs is at https://support.claude.com/en/articles/16923645-get-started-with-claude-docs.